**How long to wait for a missing proof**

A short delay is normal and a full day is not. Access Transparency events can be served just ahead of the signed checkpoint that covers their position in the transparency log (beta), and until it is published, no proof of membership can be returned. Retry after a brief pause. Escalate any event that still lacks a proof a day afterward. The symptom during the gap is a `404` from the inclusion proof request.